**Q: Headless agent, Claude Agent SDK, no human around to approve anything. Does `"dontAsk"` mean everything gets approved?**

No. The `"dontAsk"` permission mode denies calls that would show a permission prompt. It is meant for your situation: headless agents with nobody to approve calls.

Two qualifications apply. A mod you installed can still approve some of the calls that would otherwise be denied. And most calls that match an allow rule still run, though not all, so put the tools the agent needs in your allow rules, for example through `allowed_tools` in Python or `allowedTools` in TypeScript. The mode that runs tool calls without asking for approval is `"bypassPermissions"`, which belongs only in isolated environments. Set the mode with `permission_mode` (Python) or `permissionMode` (TypeScript).